Among the causes of `invalid credential` in a Claude Enterprise MCP tunnel client's log, two are mismatches between the install and its tunnel. In the first, your tunnel ID differs from the one on the tunnel's page, so you correct the wrong tunnel domain or ID. In the second, the connect token belongs to another tunnel, so you replace it. The old token appears on that other tunnel's page; revoke it only if no install there uses it.